An engineer building a community-theater props tracker has her private server running and healthy logs on screen. While creating a session in the Claude Console, she picks an environment and a warning appears. She wonders whether her containers are at fault.

This can happen with MCP tunnels on Claude Platform, which are in research preview and connect Claude to private MCP servers. When a session uses a tunnel, the setup order is to add the server under **MCP servers**, set **Subdomain** and **Path**, and then select an environment. At that point the Console may warn that the environment blocks MCP servers. The warning's subject is the selected environment. Anthropic's guidance for handling it is under the topic "Use the tunnel in an agent", which she should consult before clicking **Create session**.